While filling in a model's balance sheet, a treasury analyst finds a filing line for the portion of long-term borrowing that is current. He is unsure whether it belongs with long-term debt or in a separate row.

The SEC Filings Data Extraction Reference in the 3-statement-model skill of Anthropic's anthropics/financial-services repository sends it to Current Debt. Its mapping from the Consolidated Balance Sheets reads:

| Filing line item | Model line item |
|---|---|
| Cash and cash equivalents | Cash |
| Accounts receivable, net | AR |
| Inventories | Inventory |
| Property, plant and equipment, net | PP&E (Net) |
| Total assets | Total Assets |
| Accounts payable | AP |
| Short-term debt / Current portion of LT debt | Current Debt |
| Long-term debt | LT Debt |
| Retained earnings | Retained Earnings |
| Total stockholders' equity | Total Equity |